Before launching a language-tutoring site on Claude in Microsoft Foundry, a developer sketches a nightly script. It would check how much prepaid allowance remains and email someone to top it up before lessons stop working.

That script has nothing to check. Claude in Microsoft Foundry measures usage in Claude Consumption Units (CCUs), and CCUs are not prepaid credits. No CCU balance exists to draw down, and no CCU commitment is required. The unit denominates usage, which is metered hourly and invoiced monthly in arrears on the Azure bill through the Azure Marketplace.

The developer can drop the top-up job. To keep an eye on spending for the tutoring site, the fitting tool is Azure's Cost Management, which monitors and forecasts the costs associated with Claude usage.